**"Nothing was saved," but the file is there**

A user of Fatima's trip itinerary tool, which appears inside Claude, sends a confused report. The tool announced that nothing was saved, yet the save prompt was still on screen, and clicking its button delivered the file.

Fatima's tool is an MCP App, an MCP server's interactive UI, exporting through `app.downloadFile` (`@modelcontextprotocol/ext-apps` 1.1.2 or later). The MCP Apps SDK stopped waiting after its default 60 seconds and rejected the promise with `Request timed out`. Claude sets no time limit on the **Download file** dialog, so it can remain open with a working **Download** button after the timeout. The app therefore shouldn't claim that nothing was saved. Fatima rewords the message in her TypeScript:

```ts
let message = "Download started.";
try {
  const { isError } = await app.downloadFile({ contents });
  if (isError) message = "The download didn't finish.";
} catch {
  message = "The download couldn't be confirmed.";
}
```